**Session budgets: availability and beta header**

Session budgets, the hard spend caps for Claude Managed Agents sessions, are in beta on every model that Managed Agents supports. Three platforms offer them: the Claude API, Claude Platform on AWS, and Claude Models on Google Cloud (Anthropic managed). Using the feature requires this beta header:

```
managed-agents-2026-04-01
```